# Design note: hover cards for Claude API citations

## Goal

Our answer view shows responses that Claude writes from documents we send through the Claude API with citations enabled. Citations are structured records of which document passage supports each claim. We will draw a small marker next to each cited claim, and hovering over it will open a card showing where the information came from.

The card should let users do three things: see that the answer rests on real document content, check it against the original, and understand the context around the cited piece.

## Mapping citation fields to the card

**Quotation.** The body of the card shows `cited_text`. This field is the exact text from our document that supports Claude's statement, so we display it unchanged.

**Heading.** The card is labeled with `document_title`, the title we assigned to the document in the request. Titles should therefore be names that a user will recognize.

**Link target.** Some requests include several documents. `document_index` says which one Claude is referring to, and we use it to choose the file that the card opens.

**Location for PDFs.** The footer shows a page range, taken from `start_page_number` (the beginning of the cited text) and `end_page_number` (its end).

**Location for plain text.** Citations into plain text documents carry character positions in place of page numbers. Those positions pinpoint where in the text the information was found, so for these documents we highlight the matching span and omit the page range.